Hana maintains an attendance tracker for an online choir and wants her Linux program to be told when people arrive or leave a rehearsal. In the Zoom Video SDK for Linux, session events are delivered through `IZoomVideoSDKDelegate`, the callback interface that includes methods such as `onUserJoin` and `onUserLeave`. Hana registers her delegate object on the main interface, `IZoomVideoSDK`, by calling `addListener(IZoomVideoSDKDelegate* listener)`. When she no longer wants events, she passes the pointer to `removeListener(IZoomVideoSDKDelegate* listener)`. Both methods return `void`, according to the Linux API reference in the partner-built Zoom plugin's video-sdk skill.

```cpp
void startListening(IZoomVideoSDK* sdk, IZoomVideoSDKDelegate* listener) {
    sdk->addListener(listener);
}

void stopListening(IZoomVideoSDK* sdk, IZoomVideoSDKDelegate* listener) {
    sdk->removeListener(listener);
}
```